# Annotated listing: a token, a beta and a stop reason in the Anthropic Python SDK

The script below asks Claude Opus 4.6 on Amazon Bedrock's `bedrock-runtime` endpoint to summarize a conversation with compaction on demand, a beta feature. Install the SDK with `pip install -U "anthropic[bedrock]<2"`. That command gets the last major version before API version `2026-10-21`, which models numbered 4.6 or lower don't support on Bedrock.

```python
from anthropic import AnthropicBedrock

client = AnthropicBedrock(
    api_key="your-bearer-token",                  # 1
    aws_region="us-west-2",
)

response = client.beta.messages.create(           # 2
    model="global.anthropic.claude-opus-4-6-v1",
    max_tokens=16000,
    betas=["compact-2026-09-04"],                 # 3
    messages=[
        {"role": "user", "content": "List the tables for a library app."},
        {"role": "assistant", "content": "Book, Member, and Loan."},
        {"role": "user", "content": "Now suggest columns for Loan."},
    ],
    compaction={"type": "summarize"},             # 4
)
print(f"Stop reason: {response.stop_reason}")
```

1. `api_key` holds a Bedrock bearer token, an alternative to AWS credentials. The TypeScript counterpart, from `@anthropic-ai/bedrock-sdk`, is `new AnthropicBedrock({ apiKey: "your-bearer-token", awsRegion: "us-west-2" })`. A client built as `AnthropicBedrock(aws_region="us-west-2")` passes no keys in code. For ordinary requests, a token client calls `client.messages.create`, for example with `us.anthropic.claude-opus-4-6-v1`.
2. Beta requests go through `client.beta.messages.create`.
3. The SDK moves this list into the request body. It calls InvokeModel, as the `ant` CLI does, and InvokeModel finds betas in the body's `anthropic_beta` array rather than in a header.
4. This parameter accompanies the beta name and requests the summary of `messages`.

Lines 3 and 4 change together. To use another beta, replace both the name and the parameter with that beta's own.